Halfway through a long run, a podcast-hosting company's developer pushes a corrected set of feed-validation instructions to GitHub. The agent carries on as if nothing changed. She then adds a second repository to the running job, and its instructions aren't announced to the agent either.

Both results are expected in Claude Managed Agents. Repository skills, the `SKILL.md` instructions under a mounted repository's root `.claude/skills` directory, are scanned once, at session start. The scan reads the repository state checked out at that moment: the branch or commit in the `github_repository` resource's `checkout`, or the default branch otherwise. Commits pushed mid-session are not picked up, and repositories added to a running session are not scanned.

To use the corrected instructions, she starts a new session with both repositories mounted and a checkout that includes the fix. Repository skills load in cloud sandboxes only.